**How do I make sign-ins expire sooner for my Claude organization, and will that cut off the ones people already have on remote machines?**

At claude.ai, open **Organization settings > Organization and access** and set **Shortened session length** under **Security**. With a Claude account, the Claude Code sign-in that Claude Desktop makes on a remote machine lasts up to 30 days, or this session length if it's shorter.

Two limits apply. The setting doesn't shorten the sign-in of Desktop's Code tab, which an SSH session can also run on and which lasts up to 30 days. It also caps only new sign-ins, so one that was already made may keep its full length. To end an existing sign-in, sign the member out with **Sign out everywhere** under **Organization settings > Members**.